A logistics company runs its shipment-tracking backend on Java and builds everything with Maven. One of its developers wants to add an AI agent that investigates delayed deliveries, and she is about to hand-write HTTP calls because she assumes there is no Java library for the job.

Claude Managed Agents, a beta part of Claude Platform built around agents, environments and sessions, is available through the Anthropic Java SDK. She needs one Maven dependency, with groupId `com.anthropic` and artifactId `anthropic-java`. The Managed Agents examples for Java use version `3.24.0`:

```xml
<dependency>
    <groupId>com.anthropic</groupId>
    <artifactId>anthropic-java</artifactId>
    <version>3.24.0</version>
</dependency>
```

With that entry in the project's Maven build, she can create a client and reach Managed Agents through typed builder calls such as `client.beta().agents().create(...)`, with no request bodies to assemble by hand.